Owen maintains an AD FS server for a regional bank. He entered a plain-name identifier of the gateway's relying-party trust as the token audience for Claude Desktop, then tried a GUID, and neither matched.

The field is `resource`, an attribute of the `inferenceIdpOidc` identity-provider object in Claude Desktop on 3P (since version 2.7032.0). For AD FS it must be one of the relying-party trust's identifiers. A value with no scheme is sent as `https://<value>`, which explains why a plain name or GUID does not match.

Owen adds an identifier of the form `https://…` or `urn:…` to the trust in AD FS and enters that same string in `resource`. The attribute is only for use with `bearerTokenType` set to `access_token` and an identity provider that supports RFC 8707. After his change, users must sign in again.